Tomás is writing his first Terraform file for Claude Managed Agents and wonders whether he needs one resource type for an environment in the cloud and another for one that his team hosts. He needs just one. In the Anthropic Terraform provider, which is in public beta, `anthropic_beta_environment` is the unified Environment resource for both cloud and self-hosted environments.

Only one argument is required: `name`, a human-readable string.

```terraform
resource "anthropic_beta_environment" "example_beta_environment" {
  name = "python-data-analysis"
}
```

The other six arguments are optional: `betas`, `config`, `deletion_protection`, `description`, `metadata` and `scope`. If Tomás wants to label the environment, `description` takes a string and `metadata` takes a map of user-provided key-value pairs whose values are strings.